The Video SDK triage intake reference in the Zoom plugin for Claude is organized as five numbered steps for gathering information about a Zoom Video SDK problem. Step one covers the platform and UI choice, and step two collects session basics. Step three deals with auth, meaning the signature/JWT. Step four places the problem in a symptom bucket, which is a category of failure. Step five asks for logs and a minimal repro, the shortest set of steps that reproduces the issue.